Finance associate Omar can open the company's billing system himself, so he's puzzled when Claude says in the `#general` Slack channel that it can't reach it. He has been testing requests one at a time to work out what is available.

His own permissions are the wrong guide. Claude Tag, Claude working inside Slack channels, has access set per channel rather than per person. The way to learn what a session can reach is to ask it:

```
@Claude what can you access from this channel?
```

Claude lists its current reach. If billing is missing, that channel was not granted access. Another channel, perhaps the finance team's, may have it, so Omar can ask the same question there. If `#general` really needs the access, an Owner or a Claude Tag admin of his Claude organization can add it.